A person who hits a Claude rate limit sooner than expected, or who wants to understand the total on an API bill, needs to know what is being counted. The answer is the same in both cases: usage is calculated from the chunks that text is split into for the model to process. These chunks, each carrying a numerical ID, are called tokens, and they are the measurement unit for Claude usage.